**Structured outputs: first-request cost, exceptions and compatibility**

Structured outputs in the Claude API hold a response to a JSON schema. The feature comes in two forms. JSON outputs, set with `output_config.format`, control the format of Claude's reply, and strict tool use, set with `strict: true` on a tool, holds tool inputs to their schemas.

A schema has to be compiled before it can be used. The first request with a new schema pays this one-time cost as extra latency, and later requests with the same schema draw on a cache that lasts 24 hours. Claude Opus 5.6 and Claude Sonnet 5.6 are a partial exception: they can compile the same JSON output schema again on a later request, and frequent compiling can produce a 429 or 529 error.

The promise of valid, parseable output covers responses that finish normally. When Claude declines for safety reasons, `stop_reason` is `"refusal"` and the output may not follow the schema. When `stop_reason` is `"max_tokens"`, the output may be incomplete, and the remedy is a larger `max_tokens`.

Several API features combine with structured outputs: the Batches API, streaming, token counting and extended thinking all work. Two do not. A request that pairs structured outputs with citations returns a 400 error, and message prefilling is also incompatible. Web search sits between these cases on Claude Opus 5.6 and Claude Sonnet 5.6: the search works alongside structured outputs, but the resulting JSON contains no citations.